**Making Claude Cowork flag billing entries by the company's own rules**

A flag on a law firm's billing entry should rest on the company's own block-billing or staffing rule. A generic rule from a textbook is not the standard that an outside counsel review is meant to apply. In Claude Cowork, the prompt's wording points Claude to the right yardstick: the user asks it to flag entries that are "off-pattern against our billing guidelines".